When a member has a one-to-one DM with Claude in Slack, that member's personal claude.ai connectors are the ones that apply. Inside a channel, those same personal connectors can serve the member's own tasks, provided the member has first given Claude permission. The connectors that an admin adds in Claude Tag are different, because no individual person owns them. Their owner is the agent identity.